When one image is a local file and another is hosted online, a single user message to Claude can carry both along with the question. The Anthropic C# SDK puts all three blocks in one `List<ContentBlockParam>`. The local file is encoded into a `Base64ImageSource`, the question is a `TextBlockParam`, and the hosted image is given by address through `UrlImageSource`.

```csharp
string imageData = Convert.ToBase64String(File.ReadAllBytes("chart.png"));

var message = new UserMessageParam
{
    Content = new List<ContentBlockParam>
    {
        new ImageBlockParam { Source = new Base64ImageSource { Data = imageData, MediaType = MediaType.ImagePng } },
        new ImageBlockParam { Source = new UrlImageSource { Url = "https://example.com/chart.jpg" } },
        new TextBlockParam { Text = "What is in these images?" },
    },
};
```